After a product sunset, a payroll software vendor clears out about forty Slack conversations. A few refuse to go, and the response carries a status but no machine-readable code. The developer tries switching Claude off again, with no effect.

Switching Claude off won't help here. When a channel removal in the Claude Tag API (beta, available only to Claude Enterprise organizations) returns `400` with no `error_code`, nothing was removed, for one of two reasons:

- The conversation is a group direct message. Skip it.
- The channel has certain settings that an organization owner manages in claude.ai, such as a restricted runner pool. Ask an organization owner to remove the channel in claude.ai.

Both cases apply to every organization, whether Claude is on or off. No field marks a group direct message, but the error message of the rejected change does, so the script should log that message.